**The review page won't open for a team lead**

Marisol runs a support team that uses Claude Tag daily. A colleague sent her the link to the admin page listing scheduled jobs, saved memory and network exports, but she can't get in. That is expected: the Claude Tag **Activity** page opens for Owners of the Claude organization, and Marisol is not an Owner.

She still has ways to review Claude's work, because the other Claude Tag audit trails are visible to anyone with access to the underlying surface. In a Slack channel she belongs to, she can read the threads where Claude works and ask it which triggers are set up there. If she has access to a connected service's audit log, she can find Claude's actions under the service account provisioned for that connector. For anything on the Activity page itself, she needs an Owner.